An allow rule meant for a documentation folder can end up matching `/private/docs/plan` or `/docs-old` if its expression is simply `/docs`. The cause is that Claude Tag path patterns are free to match at any position in a request's path. Adding `^` at the front ties the match to the start, so `^/docs/` selects only paths beneath `/docs/`, and the bare path `/docs` falls outside it. Both expressions are values for `match.path_patterns` on a Bundle's domain entry in the Claude Tag API (beta, Claude Enterprise organizations only).